At a weekend workshop, instructor Naoko has thirty attendees with finished agent scripts and four different setups. Hands go up with the same question: what do I type to start it?

The command for a Claude Agent SDK script depends on the language and the install method. A TypeScript script runs through tsx, a tool that runs TypeScript files directly:

```bash
npx tsx agent.ts
```

Attendees whose existing project uses CommonJS name the script `agent.mts`. That extension makes tsx treat the file as an ES module, so top-level `await` works without converting the whole project:

```bash
npx tsx agent.mts
```

Python attendees who installed the SDK with the uv package manager run:

```bash
uv run agent.py
```

Those who installed it with pip keep their virtual environment activated and run:

```bash
python agent.py
```

Naoko also reminds everyone to set `ANTHROPIC_API_KEY` in the same shell first.